`DO_NOT_TRACK` is an environment variable that many developer CLIs recognize as a cross-tool convention, and Claude Code honors it. Setting it to `1` opts out of Claude Code telemetry with the same effect as `DISABLE_TELEMETRY`, which includes turning off feature-flag fetching. Claude Code reads `DO_NOT_TRACK` as a standard boolean, so a value of `0` leaves telemetry on.

```bash
export DO_NOT_TRACK=1
claude
```